Tomasz wanted `claude -p` commands on his self-hosted runner to use `--nested-model-access` even though login is forced on that host. He switched the option on through server-managed settings, then tried the HKCU registry on the Windows runner, and nothing changed.

Claude Code ignores `allowNestedModelAccessUnderForceLogin` (v2.1.327 or later) in both of those places. It is a managed-only key, and it belongs in one of these:

- the MDM policy, if the machine has one
- otherwise, a managed settings file
- the helper's output, if a `policyHelper` supplies the machine's settings

His runner has an MDM policy and no `policyHelper`, so Tomasz sets the key to `true` in the policy. He leaves it off every other machine: any program can pose as the runner, so with the key on, `forceLoginOrgUUID` and `forceLoginMethod` aren't a security boundary.